TextToQuant, a backtesting plugin in the Claude marketplace, offers several actions from Claude besides running a test of a trading strategy. Users can scan the crypto market and set alerts. They can also export a strategy to Pine Script, and they can share any backtest run as a public interactive report.